`credentialKind` tells Claude Desktop on 3P how to authenticate when it fetches a plugin marketplace, which is a `marketplace.json` catalog of plugins. It takes one of four values:

- `"anonymous"` (default): the host needs no sign-in, and no credential is sent.
- `"userGit"`: each user has read access through their own account, and Claude Desktop sends the credential from the user's git credential helper, as HTTP Basic for a `url` source.
- `"credentialHelper"`: a script supplies a token, and Claude Desktop sends what the helper prints.
- `"inferenceCredential"`: the gateway or bootstrap server hosts a `url` marketplace, and Claude Desktop sends that server's existing credential.